Pharmacists at a veterinary clinic chain say Claude has stopped answering stock questions from the internal inventory MCP server. The developer's habit is to reinstall everything and hope.

For an MCP tunnel in Claude Enterprise, reinstalling skips the diagnosis. A few log commands, run on each install of the tunnel stack, show whether the failure comes from the connection, the certificate, or the MCP server. Two logs matter. The `tunnel-client` log shows whether Anthropic accepted the connect token, and the `mcp-proxy` log shows TLS handshake failures and the status the server returned.

On Docker Compose, from the install's deployment directory:

```bash
docker compose logs --since 15m tunnel-client
docker compose logs --since 15m mcp-proxy
```

If the clinics run the stack on several hosts, each install gets its own check. For a research preview tunnel, these commands apply only on release 3.0.0 or later.